Claude Code differs from Claude.ai in what it can reach. Claude Code, the agentic coding tool, has direct access to your files, your terminal, and your entire codebase, and Claude.ai does not. With that access, you no longer copy and paste code back and forth, because Claude Code goes into the project and does the work itself.